**Whom to contact about rate limits, models or API errors**

A team calling Claude through its own Google Cloud project might wonder where to take a rate limit question, given that the charges land on a Google Cloud bill. With Claude Models on Google Cloud (Anthropic managed), rate limit questions and anything about Claude itself, such as models and API errors, go to Anthropic Support.